Priya maintains a backend that serves Claude through Google Cloud, and she needs to swap the storage bucket that one user profile uses in Europe. She wants a single API call for the job.

The Claude API has a beta endpoint for this, Update Google-Managed Data Controls:

```
POST /v1/user_profiles/{user_profile_id}/providers/google/data_controls
```

A data control is one of two settings on a user profile: the customer-managed encryption key control or the customer-owned storage control. The endpoint switches either control on or off, and it also changes which key or bucket applies to a region. Priya fills the `user_profile_id` path parameter with the ID of the profile she is editing, a string that begins with `uprof_`. Her bucket swap is then a POST to that path with a `storage` object in the body.